A hard-coded allowlist has crept into the backend of a menu-design service for food trucks. Before attaching its packaged layout rules to a request, the code checks the model name and falls back to a long prompt for anything unlisted. When the team tried `claude-haiku-5-5` and `claude-opus-5-6`, both took the fallback path.

The layout rules are an Agent Skill, meaning instructions and optional templates that Claude uses automatically when relevant. Agent Skills are available on every model, so the allowlist guards against an exclusion that does not exist and can be removed.

What the code must still get right is the setup. On the Messages API, each Skill's `type` and `skill_id` go in `container.skills`, and the request includes the code execution tool. Platform limits also remain: on Microsoft Foundry, availability covers the Messages API on Hosted on Anthropic deployments only.